**Checking whether a sent event is still queued**

Code that submits a `user.message` to a Claude Managed Agents session may want to know if earlier events are still ahead of it. A `null` value means the message is waiting, and an ISO 8601 date and time means it has finished processing. This check never sees `null` for `user.tool_result`, `user.custom_tool_result` or `user.define_outcome`, because the session handles those on arrival. The field that holds the value is `processed_at`, present on every persisted event together with `id` and `type`.